On-call engineers using an incident-investigation bot want to follow both what it is doing between log queries and why it suspects a given service. With default settings on Claude Opus 5.6, they see neither in any detail, because `thinking` blocks come back empty.

Setting the `display` field of `thinking` to `"summarized"` covers both needs. Claude Opus 5.6 then returns summaries of its reasoning and of its progress updates (text between tool calls longer than a sentence or two). The two kinds arrive mixed together. In the Python SDK:

```python
thinking = {
    "type": "adaptive",
    "display": "summarized",
}

client.messages.create(
    model="claude-opus-5-6",
    max_tokens=16000,
    thinking=thinking,
    messages=[{"role": "user", "content": "..."}],
)
```

The bot's interface then shows each `text` block and each non-empty `thinking` block in order, which suits a single running timeline.